The unit tests for a brewery's tasting-notes generator marshal a half-filled Claude API request and assert that every mandatory key appears in the JSON. The number shows up as `0`, but the model key is absent, and the Go developer suspects a bug.

Both results are intended in the Anthropic Go SDK, which treats required request fields in two ways:

- A required primitive such as `int64` or `string`, or a required `time.Time`, is tagged `api:"required"` without `omitzero`. Its zero value is sent.
- A map, slice, string enum such as `Model`, or struct other than `time.Time` is tagged `omitzero`, which drops the field at its zero value. This applies even when the field is required.

In `MessageNewParams`, an unset `MaxTokens` serializes as `0`, while an unset `Model` disappears. The tests should expect that split, and the production code should set both fields.